**Q: If a contract on Schedule 3.X also creates a lien, it should appear on the liens schedule as well, right? Will the corporate-legal plugin's material-contract-schedule skill look for that?**

Right, and that case is the skill's own example. Before delivery, the `material-contract-schedule` skill in anthropics/claude-for-legal runs a cross-check, and one item requires the material contracts schedule to be consistent with the other reps (representations) in the purchase agreement. The skill illustrates the item this way: "a contract on Schedule 3.X that creates a lien should also be on the liens schedule". Schedule 3.X is the skill's placeholder for the schedule that lists Material Contracts. The lien case is one illustration, and the requirement is consistency with the other reps generally.